None of the cases in a new Claude Managed Agents webhook router ever match, even though deliveries arrive and pass signature verification. One cause to check is which `type` the router reads. The payload's outer `type` is just `"event"`, so comparing it with `"session.status_idled"` fails. The event kind is nested one level deeper, as these fields from a payload show, and the field to switch on is `data.type`:

```json
{
  "type": "event",
  "data": {
    "type": "session.status_idled",
    "session_id": "session_01XYZ..."
  }
}
```